A freelancer who maintains Claude Code plugins for several clients keeps getting two questions: where the credentials go, and what happens when the link to a tool breaks. The answers depend on the MCP (Model Context Protocol) server type, and the plugin-dev toolkit's comparison in anthropics/claude-plugins-official sets them side by side.

| Feature | stdio | SSE | HTTP | WebSocket |
|---|---|---|---|---|
| Auth | Env vars | OAuth/Headers | Headers | Headers |
| Reconnect | Process respawn | Automatic | N/A | Automatic |

A stdio server, which runs as a local child process, takes credentials through environment variables and recovers by process respawn. SSE (Server-Sent Events) is the only type listed with OAuth, and it also accepts headers. HTTP and WebSocket authenticate through headers. SSE and WebSocket reconnect automatically, and reconnection is not applicable to HTTP.